Automatic pickup of the newest Agent Skill release helps a developer who edits and re-uploads a Skill all day, and it endangers a live agent. On the Claude API, any member of the workspace can upload a version, and requests that track the newest one switch to it immediately. Leaving the field blank offers no protection. A Skill entry in the Messages API `container["skills"]` list follows the newest release whether its `version` reads `"latest"` or is omitted, and only a specific version ID holds production behavior in place.